The `supplier-quote-request` skill in Claude for Manufacturing singles out one thing Claude should not do when two revisions of a drawing conflict: send both and let the supplier work it out. The skill acknowledges that this looks helpful, then gives two objections. The resulting bids are not comparable, and the supplier learns that the plant's configuration control is unreliable at the moment it is pricing the job.